**Q: I'm fairly new to AI video, and QuickDesign offers several models. When would I actually pick Kling 3 Pro?**

The QuickDesign skill for the `@quickdesign/cli` tool gives Kling 3 Pro (slug `kling-3-pro`) a short list of uses. It fits a budget-tight job with simple animation and no spoken voiceover. It also fits b-roll that is not UGC (user-generated-content style video), with product rotation, atmospheric loops and abstract motion as the skill's examples. A user who explicitly names Kling is another reason to choose it.

The skill lists one further condition: voice continuity and multi-product reference fidelity are not required. A clip of a product slowly turning with no narration meets that condition, while a clip that needs one consistent voice across segments does not.